**Who can open a published chat artifact**

A published chat artifact is a legacy Claude artifact that its creator made public with "Publish" on a Free, Pro, Max, or Ultra plan. Anyone who has its link can view it and use it, and no Claude account is required for that. The exception is any feature inside the artifact that uses Claude. Visitors without an account are asked to sign up only for those features.